**Create workspace** in the Claude Console produces an Enterprise Frontier Safeguards (EFS) workspace on Claude Platform once you make these selections from the Workspaces page: **Enterprise Frontier Safeguards**, your bucket for both storage settings, and your key if you use one. The flow may ask about your end users. Answer with the test for promptable and non-promptable offerings. After a **No**, pick a user profile for your whole application, or let setup create one, which sends Anthropic your answer.